"We flipped the setting on, so where do the rules go?" asked an engineer at a publishing house that edits manuscripts on Claude Enterprise. She had expected to type filtering rules into a form. With Inference hooks, the decision comes from an AI security server: an HTTPS endpoint that receives what the organization chose to check and returns an allow or deny verdict.

Developing an Inference hooks integration means building that server. The work involves the request and verdict schemas, signature verification for requests signed with the organization's signing secret, and operational semantics, such as sustained server failures tripping the circuit breaker that stops enforcement.

Her server needs an `https://` URL on port 443, on a publicly routable host, reachable without redirects. Testing through ngrok or a similar reverse tunnel won't work, because Anthropic's network policy blocks those hosts, so she hosts it on a domain the publisher controls.